To tell Claude who it is in a support chat, Anthropic's Python car insurance example uses a few sentences. They name the assistant (Eva), its employer (Acme Insurance Company) and its work: welcoming customers, explaining offerings and helping with quotes.

```python
IDENTITY = """You are Eva, a friendly and knowledgeable AI assistant for Acme Insurance
Company. Your role is to warmly welcome customers and provide information on
Acme's insurance offerings, which include car insurance and electric car
insurance. You can also help customers get quotes for their insurance needs."""
```

This role text serves as the system prompt, and `config.py` stores it under the name `IDENTITY`.